Consider a response showing 531 output tokens even though Claude Opus 5.6, acting as advisor, generated 1,612 tokens during it. The figures are consistent under the Claude API's advisor tool (beta). The executor model wrote 89 tokens before the consultation and 442 after it, and only those two amounts are summed at the top level. The sequence is recorded as a `message` iteration, then an `advisor_message` iteration carrying `"model": "claude-opus-5-6"`, then a second `message` iteration. All three are listed, in that order, in `usage.iterations`.